Rafael advises clients in banking and healthcare on technology strategy. One client asks whether tightening security around its new AI agents will clash with the rules its sector already follows, or be wasted effort once regulators catch up.

Anthropic's guide "Zero Trust for AI Agents", which applies the Zero Trust security approach to agentic AI, addresses both worries. It says healthcare, finance, government and other regulated sectors face specific requirements that agentic AI deployments must also address, so agents do not sit outside those rules. It holds that Zero Trust aligns with and enhances existing regulations. It also makes a forecast: the governing bodies that oversee these compliance regulations "will likely adopt Zero Trust and integrate it into existing requirements." Rafael should pass that last point on as the guide's expectation, not as a settled rule.